The provisioning automation policy is an example IAM policy for Claude Platform on AWS. It grants a CI/CD role the five actions needed to create and manage workspaces:

```json
{
  "Version": "2012-10-17",
  "Statement": [
    {
      "Effect": "Allow",
      "Action": [
        "aws-external-anthropic:CreateWorkspace",
        "aws-external-anthropic:GetWorkspace",
        "aws-external-anthropic:ListWorkspaces",
        "aws-external-anthropic:UpdateWorkspace",
        "aws-external-anthropic:ArchiveWorkspace"
      ],
      "Resource": "*"
    }
  ]
}
```

No inference action appears in the list, so this policy gives the role no permission to call a model. The resource is `"*"` because `CreateWorkspace` and `ListWorkspaces` are account-scoped, and a workspace ARN has no effect on them.